"BigCo NDAs" is the label that the nda-review skill in Anthropic's commercial-legal plugin (claude-for-legal repository) gives to agreements from Fortune 500 counterparties, which the skill says generally won't negotiate NDAs. Claude is told to calibrate any RED flag, the triage result that stops an NDA, by asking whether it is truly a deal-breaker or only "different from our form". If the business relationship matters, the question becomes whether to accept the counterparty's paper, and the skill instructs Claude to escalate that decision, not make it.